# How to Prepare a Research Project for Setbacks

Phases 7 and 8 of the Skill 9 Meta-Framework, in the scientific-problem-selection skill of Anthropic's Bio-Research plugin, plan for trouble before it arrives. Allow about 2 days for Adversity Preparation (Skill 6) and about 1 day for the Problem Inversion Toolkit (Skill 7).

1. **Anticipate likely failure modes.** These become your anticipated crisis catalog.
2. **Identify an upgrade opportunity for each one.** The phase delivers an upgrade strategy per crisis.
3. **Read about earlier pivots.** Literature Integration Point 5 directs you to historical examples of productive pivots, to how others capitalized on adversity, and to second-generation projects that grew out of failures.
4. **Map your project ensemble,** the family of projects related to yours.
5. **Create crisis response protocols.** Resilience rituals and protocols are among the deliverables.
6. **Write the Adversity Playbook** in 2-3 pages.
7. **Answer the checkpoint.** Are you prepared to see adversity as opportunity, and have you planned how to upgrade, not just fix?
8. **Review the three inversion strategies** of Skill 7 and pre-plan how each applies to your likely obstacles.
9. **Write the Problem Inversion Analysis** in 1-2 pages, along with a quick-reference guide for crisis. You may not need this material now, but the framework will be ready when a crisis hits.

Two red flags from Skills 5-6 should interrupt these steps. If every failure mode you list is existential, the project is too risky and you return to Skill 2, the risk assessment. If your decision tree from Skill 5 shows no clear decision points, you need more flexibility and return to Skill 4, the parameter strategy.